# Server-to-Server OAuth and User OAuth: Rivet Keys Compared

In the Rivet SDK environment variable reference of the partner-built Zoom plugin for Claude, three core keys depend on the authorization model. One belongs to Server-to-Server (S2S) OAuth, and two belong to User OAuth.

| | Server-to-Server OAuth | User OAuth |
|---|---|---|
| Always required | `RIVET_CLIENT_ID`, `RIVET_CLIENT_SECRET` | `RIVET_CLIENT_ID`, `RIVET_CLIENT_SECRET` |
| Model-specific keys | `RIVET_ACCOUNT_ID` | `RIVET_REDIRECT_URI`, `RIVET_STATE_STORE_SECRET` |

**Shared ground.** Whichever model applies, the module needs its OAuth or product client ID and client secret. These are the only two keys that the reference marks as required without a condition, and both come from the app's Basic Information page in the Zoom App Marketplace.

**The S2S side.** `RIVET_ACCOUNT_ID` supplies the account ID for Server-to-Server OAuth module clients. It is listed as "S2S only", so a User OAuth setup does not need it. The value sits under App Credentials for the Server-to-Server OAuth app in the Zoom App Marketplace.

**The User OAuth side.** Two keys are listed as "User OAuth only". `RIVET_REDIRECT_URI` is the redirect URI for the install/callback flow, and it corresponds to the Redirect URL under OAuth settings in the Marketplace. `RIVET_STATE_STORE_SECRET` is the signing secret for the state store.

**A difference in origin.** The account ID and the redirect URI are both looked up in the Zoom App Marketplace. The state store secret is not: the developer generates it, and the reference says to store it in a secret manager.